Retiring a Claude Managed Agents memory store (public beta) and scrubbing one of its historical snapshots follow the same pattern over plain HTTP: a `POST` to the resource's path with an action name appended. To retire the store, a step that cannot be reversed, call `POST /v1/memory_stores/{memory_store_id}/archive`. To scrub a memory version, which remains possible on an archived store, call `POST /v1/memory_stores/{memory_store_id}/memory_versions/{version_id}/redact`. Send the `agent-memory-2026-07-22` beta header, and leave out `managed-agents-2026-04-01`, since the two together produce a 400.